Writing in Rust, a developer of a greenhouse monitoring service lets Claude request sensor readings through the Messages API. Sometimes a sensor is offline, and the developer has not decided how the failed read should be reported back.

The Rust SDK has no tool runner, the beta helper that automates tool execution in SDKs such as Python and TypeScript. This developer therefore writes the manual loop and handles Claude's tool calls directly. That work has three parts. The code parses the `tool_use` blocks in which Claude calls a tool. It formats `tool_result` responses that carry each tool's outcome. It handles errors with `is_error`, which is the piece that applies to the offline sensor.

In SDKs that do include the tool runner (Python, TypeScript, C#, Go, Java, PHP and Ruby), the runner takes care of the agentic loop and error wrapping automatically.